**Q: Descript plugin for Claude: what's in it?**

Under "What's included," Descript's Claude marketplace listing names these items:

- article-to-video turns a blog post, article, or newsletter into a short video.
- batch-edit-recordings runs one edit across many recordings.
- create-clips cuts the best moments of a long podcast, interview, or livestream into captioned clips or audiograms.
- create-social-ad makes a 15 to 60 second ad or promo from your own material.
- edit-podcast-recording turns a raw podcast or interview into a finished episode.
- edit-talking-head-video turns a raw talking-head recording, like a vlog, tutorial, or course lesson, into a finished video.

Descript itself is a video and podcast editor that you direct from Claude by describing the edit you want.